When the policy advisor guide fails to show up in `/etc/openshell/skills/` under the docker driver of NVIDIA OpenShell 0.1.2, the cause is how that driver runs the workload: as non-root, without any capabilities, and not writable. Placing the guide's two files at that path is a job for OpenShell's supervisor, which cannot complete it under those conditions. This explanation comes from Anthropic's claude-quickstarts `openshell-policy` quickstart, which points to `ISSUES.md`.